`client.Beta.Messages.ToolRunner` creates the beta tool runner in the Claude API's C# SDK, a helper that runs tools when Claude calls them and manages the request/response cycle. It takes two arguments. The first is a `MessageCreateParams` with `Model`, `MaxTokens` and `Messages`. The second, separate from those parameters, is the collection of tools, such as `[getWeatherTool]`, where `getWeatherTool` is a `BetaRunnableTool` defined earlier. Awaiting `runner.RunUntilDoneAsync()` then carries the loop to its end.

```csharp
var client = new AnthropicClient();

var runner = client.Beta.Messages.ToolRunner(
    new MessageCreateParams
    {
        Model = Model.ClaudeOpus5_6,
        MaxTokens = 1024,
        Messages = [new BetaUserMessageParam { Content = "What's the weather in San Francisco?" }],
    },
    [getWeatherTool]
);

Console.WriteLine(await runner.RunUntilDoneAsync());
```